**Q: How has Claude changed the way World Wide Technology's sales people prepare for customer meetings?**

Anthropic's case study on World Wide Technology (WWT) names two tools. The first is market scan, a research tool that business teams shaped with Claude after two earlier attempts to build it had failed. WWT's sales engineers arrived at customer meetings already briefed by it. The second is a pre-sales application, most of which business users built with Claude. WWT was taking that application through security review at the time of the case study, so its wider effect was still an expectation: as it reaches more of the company, more sellers will have a new way to engage the customers they serve.